On a Windows device where Claude Desktop on third-party (3P) was set up with the standard installer rather than the offline one, an administrator reviewing endpoint security rules will find a `claude.exe` that carries an Authenticode signature from the publisher `Anthropic, PBC`. Its location is:

```
%LOCALAPPDATA%\Claude-3p\claude-code\<version>\<build-id>\claude.exe
```

That executable runs the app's chats, tasks, and Code sessions, and it is known as the agent helper.